`CopyToAsync`, the .NET `Stream` method, is the last step in saving a binary response from the Anthropic C# SDK. A binary response is the `HttpResponse` that methods such as `client.Files.Download` return for Claude API data that shouldn't necessarily be parsed. Call `ReadAsStream()` on that response first, then copy the resulting stream to its destination, which can be a file or any other `Stream`.

```csharp
using System.IO;
using Anthropic;
using Anthropic.Models.Files;

AnthropicClient client = new();

FileDownloadParams parameters = new() { FileID = "file_id" };
var path = "/home/user/documents/report.pdf";

using var response = await client.Files.Download(parameters);
using var contentStream = await response.ReadAsStream();
using var fileStream = File.Open(path, FileMode.Create);
await contentStream.CopyToAsync(fileStream);
```